# Storing Security posture results from several organizations: a schema walk-through

A team that reports on multiple organizations under one parent organization can collect Security posture results, which compare Claude settings with Anthropic's recommended controls, from the Compliance API's current-results endpoint. Each call covers one organization and gives an `id`, a `display_name` and a `rating` for every control it lists. This SQL table holds those snapshots:

```sql
CREATE TABLE posture_snapshot (
  org          TEXT NOT NULL,
  fetched_at   TIMESTAMP NOT NULL,
  control_id   TEXT NOT NULL,
  display_name TEXT NOT NULL,
  rating       TEXT NOT NULL CHECK (
    rating IN ('passed', 'failed', 'not_attested', 'descriptive')
  ),
  PRIMARY KEY (org, fetched_at, control_id)
);
```

`control_id` is the column to join on. A control's identifier is the same in every organization, so `sso_enabled` names the single sign-on control wherever it appears, and a `GROUP BY control_id` compares like with like. The display name goes in its own column for labels.

The `CHECK` constraint lists four values because a control always has exactly one of these four results. One `rating` column per row is enough.

Keep `not_attested` distinct from `failed`. It marks a manual control, the kind a person decides, that has no attestation in effect. An attestation is a person's recorded statement about the control, so these rows make a list of controls waiting for someone's statement.

The table has no comment column on purpose. An attestation can hold a comment of up to 2,000 characters, the answer to a question the claude.ai page asked, but the endpoint does not return it. Activity Feed activities omit it too and do not indicate whether one exists.